"The fix is pushed, how do I get it right now?" a QA engineer asks in team chat. He hasn't enabled any automatic refresh for the team's Claude Code plugin marketplace, the catalog his plugins come from.

Without background auto-update, he pulls changes by hand. Inside a Claude Code session he runs:

```
/plugin marketplace update <name>
```

From the shell he can run this instead:

```bash
claude plugin update <plugin>@<name>
```

Here `<name>` is the marketplace's name and `<plugin>` is the plugin's name. One condition applies to manual updates and to auto-update alike: he receives a new copy of a plugin only when its computed version changes. If he updates and still sees the old behavior, the thing to check with the maintainer is whether the release changed that version.